**Q: I wrote a test asserting that the plugin count from the Claude Enterprise Plugins API equals the number of plugins in our release manifest. Sound assumption?**

It's fragile. The inventory from `GET /v1/organizations/plugins` isn't a record of your pipeline's uploads. Both members and administrators are able to add plugins in claude.ai, so the list might contain entries that none of your pipelines created, and the count can exceed your manifest.

The list also omits one category: plugins that Anthropic publishes are not inventoried at all. A sturdier test confirms that each plugin your pipeline uploaded appears in the inventory, and treats additional entries as expected.